**Stopping organization members from sending thumbs up/down feedback**

An organization on a Claude Team or Enterprise plan can prevent its members from sending thumbs up/down feedback to Anthropic. The roles that can make this change are Owner and Primary Owner. A person in either role opens Organization settings, goes to Data and Privacy and uses the control named Rate chats. Feedback in the Workbench is switched off in a different place, Settings -> Privacy, which only Org Admins can use.